# Design note: routing one conversation across Claude Sonnet 5.6 and other models

This note covers a Claude Messages API service in which a router, a rollback or a fallback can hand a running conversation to a different model, with Claude Sonnet 5.6 as one of the targets. The question is what to do with thinking blocks, the parts of earlier responses that hold a model's reasoning.

**Decision: the router forwards the complete history on every switch.** It doesn't filter thinking blocks by model. When the target model can't read a block, the API drops that block and doesn't bill for it.

**What survives a switch depends on direction.**

| Direction | Reasoning carries over |
| --- | --- |
| Into Claude Sonnet 5.6 | Only from Claude Sonnet 5.5 or earlier, Claude Opus 5.5 or earlier, and Claude Haiku 5.5 or earlier |
| Out of Claude Sonnet 5.6 | Only to Claude Opus 5.6 |
| Back to Claude Sonnet 5.6 after leaving | Claude Sonnet 5.6 reads its own blocks again |

The relationship with Claude Opus 5.6 runs one way. An escalation from Claude Sonnet 5.6 to Claude Opus 5.6 keeps the reasoning, but Claude Opus 5.6 isn't among the models whose reasoning carries into Claude Sonnet 5.6. The third row is a further reason to keep the history whole, since blocks that were unreadable during a detour become readable on return.

**Decision: each stored conversation records its originating account.** A thinking block from Claude Sonnet 5.6 is usable only in the account that produced it or in a linked account. If the conversation is sent through any other account, the API drops those blocks. The replay job therefore looks up the recorded account and sends the conversation through it. Teams arriving from Claude Sonnet 5, Claude Sonnet 4.6, Claude Sonnet 4.5, Claude Sonnet 4 or Claude Haiku 4.5 should treat this as a new constraint.